**Q: My output preference is Notion, and my business partner prefers Canva. Am I right that marketing-monday handles either, without overwriting old pages?**

Yes. The marketing-monday skill in Anthropic's Small Business plugin delivers the same brief content in the form the owner's stored preference names: docx, md, notion or canva. A docx or md preference produces a DOCX or markdown file. For Notion, Claude creates a page through the connector at a named destination and never overwrites. For Canva, it creates a Canva Doc through the Canva connector, as a new design each run, named with the date, and tables become lists. If Notion or Canva is not connected, the skill falls back to the visual artifact, its HTML version of the brief, and tells the owner that this is why.